One generic pager will not serve every list in Anthropic's Compliance API. A response for sessions, session messages, organizations, users, roles, role permissions, groups, group members, projects, or project attachments supplies `next_page`, to be sent back as `page`; this is the page-token scheme. A response for chats, chat messages, or activities supplies `first_id` and `last_id`, to be sent back as `before_id` or `after_id`; this is the cursor scheme. No pager is needed for files, which are fetched individually by ID.